**Create Enrollment URL**

Create Enrollment URL is an endpoint of Anthropic's beta User Profiles API that acts on an existing user profile, the record of an end customer registered by a platform.

```
POST /v1/user_profiles/{user_profile_id}/enrollment_url
```

The call creates a link. That link sends the profile's end customer to the Verification Portal from Claude Platform on AWS, and the profile concerned is the one whose ID appears in the path.